Marta teaches statistics and wants her notebook to show students Claude's written explanation in one cell and hold the plotting program in a separate variable. So far she has been cutting the reply apart with a text editor.

A short Python helper from the Claude Cookbook recipe "Using Haiku as a sub-agent" (March 13, 2024) does the cutting. It assumes the prompt told Claude to enclose its code within `<code>` tags, as the recipe's prompt to Claude Opus 5.5 does.

```python
def extract_code_and_response(response):
    start_tag = "<code>"
    end_tag = "</code>"
    start_index = response.find(start_tag)
    end_index = response.find(end_tag)
    if start_index != -1 and end_index != -1:
        code = response[start_index + len(start_tag) : end_index].strip()
        non_code_response = response[:start_index].strip()
        return code, non_code_response
    else:
        return None, response.strip()
```

Marta passes in the response text and receives a pair: the code first, the prose second. The prose covers only what precedes `<code>`. When a tag is missing, the code comes back as `None`.